**`/champion-kit:routines`**

`/champion-kit:routines`, part of the Champion Kit plugin for Claude Code, gives ready-to-paste `/schedule` lines for five routines: a weekly patterns digest, a monthly stale guidance check, a weekly question digest, a quarterly maturity check, and a monthly lead update draft. Scheduled tasks are in research preview. They run unattended in the cloud, so each line limits what it reports, makes no edits, and tells the session not to call connectors. The README advises keeping that wording and removing every connector possible when pasting.